**New to this. Our EFS bucket passed Test setup, so is every workspace writing to it now?**

Not yet. Passing the test doesn't assign the bucket to anything. With customer-owned storage in the Enterprise Frontier Safeguards (EFS) beta, you choose the bucket separately for each workspace that should use it.

In the Claude Console, open the workspace's Data retention page and select the **Enterprise Frontier Safeguards** card. Pick your bucket under **Sealed Safety Data storage**, then save the workspace. Repeat this for the other workspaces.

Timing matters here, because the change isn't immediate. Make the selection before a workspace starts carrying traffic that you need stored in your bucket. Selecting the bucket also ties it to the current organization, which you should treat as permanent.